A user of the VS Code extension or Claude Desktop's Code tab who does not want long conversations summarized during a break can disable that behavior in `settings.json`. The summarizing, called idle compaction, applies to conversations of 200K tokens or more left idle for about an hour. To switch it off, the Claude changelog says to give the `idleCompaction` setting the value `false`.